A live-captioning widget for amateur sports streams sends one request at a time to Claude, checks prompt length first, and never runs bulk jobs. Even the smallest ready-made inference policy gives it more than that.

A minimal custom IAM policy for synchronous inference on Claude Platform on AWS allows five actions on a single workspace ARN:

```json
{
  "Version": "2012-10-17",
  "Statement": [
    {
      "Effect": "Allow",
      "Action": [
        "aws-external-anthropic:CreateInference",
        "aws-external-anthropic:CountTokens",
        "aws-external-anthropic:GetModel",
        "aws-external-anthropic:ListModels",
        "aws-external-anthropic:GetWorkspace"
      ],
      "Resource": "arn:aws:aws-external-anthropic:us-west-2:123456789012:workspace/wrkspc_01AbCdEf23GhIj"
    }
  ]
}
```

The developer substitutes the widget's own region, account ID and `wrkspc_...` workspace ID, where the region is the one the workspace is bound to. This policy assumes AWS SigV4 authentication. If the widget authenticates with an API key instead, it also needs a separate `Allow` statement for `aws-external-anthropic:CallWithBearerToken` with `Resource: "*"`.